**Q: Which TLS versions does the Claude apps gateway load balancer on AWS accept? Can old TLS 1.1 clients connect?**

They can't. In the Claude apps gateway Terraform module for ECS Fargate (`examples/gateway/aws/terraform` in the anthropics/claude-code repository), the listener on the internal Application Load Balancer pins the security policy `ELBSecurityPolicy-TLS13-1-2-2021-06`. That policy excludes TLS 1.0 and TLS 1.1, so a client limited to those versions will not be able to connect. The listener serves the ACM certificate you supply through `acm_certificate_arn` for your internal gateway hostname. Pinning this policy is one of the module's guard rails, which aim for TLS everywhere a connection terminates.